A pediatric oncologist has one afternoon to describe how her study is built and wants a checklist so nothing is forgotten.

Section 4.1, Overall Design, of the NIH/FDA clinical protocol template in the anthropics/healthcare clinical-trial-protocol skill provides one. The description should include:

- a statement of the hypothesis
- the phase of the trial
- the type of design
- methods to be used to minimize bias
- the number of study groups/arms and the study intervention duration
- whether it is single site or multi-site
- the name of the study intervention(s)
- the names of any sub-studies

For design type, the template's examples are randomized, placebo-controlled, double-blinded, parallel design, open-label, dose escalation, dose-ranging, adaptive, cluster randomized, group sequential, multi-regional, and superiority or non-inferiority. She works down the list and chooses the terms that describe her trial.